The request form at a coffee roaster's IT desk has a field labeled "names to cover", and the developer first types the internal host of the company's handbook MCP server. The certificate is for the proxy that lets Claude Enterprise reach that server from a Docker Compose stack.

With the MCP tunnel's "Your own server certificate" option, the names come from the tunnel domain, which appears on the tunnel's page in claude.ai. Each route (a named path from the tunnel to one server) has a hostname under that domain. The certificate names one of these:

- The wildcard `*.<your-tunnel-domain>`
- Each route's hostname

For a route called `docs` on the domain `abc123.tunnel.anthropic.com`, the hostname is `docs.abc123.tunnel.anthropic.com`, and the wildcard form is `*.abc123.tunnel.anthropic.com`. Issue the certificate directly from the self-signed root certificate authority created for the tunnel.